**How do managed settings actually reach a developer's machine?**

*I thought the only way to enforce Claude Code policy was dropping a `managed-settings.json` file on each laptop. Are there other routes?*

That file is one option among several. Managed settings, meaning the settings an organization decides for its users, most commonly arrive in these ways:

- **Server-managed settings.** Claude Code fetches them from the claude.ai admin console or from a self-hosted Claude apps gateway.
- **Device policy.** This covers MDM or OS-level policies, along with `managed-settings.json` files placed in a system directory.
- **An embedding host.** An application such as Claude Desktop supplies them through the SDK `managedSettings` option.

A developer can run `/status` and read the `Setting sources` line to see which managed source applies.